A Claude API request to `claude-mythos-5-1` that specifies no effort level runs at `high`, the default of the effort parameter for Claude Mythos 5.1. Effort matters here because it guides how much the model chooses to think. Thinking does not have to be switched on for Claude Mythos 5.1, since its mode is listed as adaptive thinking, always on.